Visual design for an MCP App, an interactive interface within Claude's conversational flow, aims at feeling native to the host environment. The app is also expected to maintain a consistent visual hierarchy and to meet accessibility standards. Brand expression remains possible within those limits, through accent colors, custom controls, and the app's content.